A team building a freight-tracking service already manages its secrets with Idira (formerly CyberArk). The engineers want each running service to prove who it is with a credential that expires quickly, and they want that same identity to open the way to the Claude API.

Idira's Secure Workload Access (SWA) supplies that identity. SWA is the SPIFFE implementation in Idira's Secrets Manager. It gives a workload a SPIFFE ID and issues it a JWT-SVID, where SVID stands for SPIFFE Verifiable Identity Document. The JWT-SVID is a short-lived JSON Web Token (JWT) that carries the SPIFFE ID.

For the freight service, the SPIFFE ID names the workload and the JWT-SVID is the token it presents. Claude Platform accepts that token through Workload Identity Federation, exchanging it for an Anthropic access token.